**Shared and separate rate limits among Claude Fable versions**

Traffic to Claude Fable 5 and traffic to Claude Fable 5.1 count against a single shared rate limit. Experience with that shared limit doesn't tell you what the newest version allows, since Claude Fable 5.2 is limited separately. Before production requests are redirected, check the rate limits that apply to your organization. The redirect itself consists of putting the Claude Fable 5.2 name, `claude-fable-5-2`, where the request's `model` value said `claude-fable-5`.